**Questions and answers: alpha, power and robustness in a trial protocol**

The answers below describe the clinical trial protocol template (FDA-Clinical-Protocol-Template.md) that ships with the clinical-trial-protocol skill in Anthropic's anthropics/healthcare repository.

*Where does Type I error first enter the sample size calculation?*
Section 9.2, Sample Size Determination, lists the Type I error rate (alpha) among the items that must be specified. Beside it are the power level (80% power is the example), the null and alternative hypotheses, the test statistic and the outcome measure used for the calculations, which the template says is "almost always the primary variable".

*Does it come up again in the analysis plan?*
Yes. For inferential tests, Section 9.4.1, General Approach, suggests indicating the p-value and confidence intervals for statistical significance (Type I error) and whether testing is one- or two-tailed. That guidance applies as appropriate, as does its companion item on descriptive statistics, which covers how categorical and continuous data will be presented, such as percentages, means with standard deviations, median and range.

*Is a single sample size calculation enough?*
No. Investigators are asked to show calculations from a suitable range of assumptions, which gauges how robust the proposed sample size is.

*Must power be considered beyond the key hypotheses?*
Section 9.2 calls for a discussion of whether the sample size gives sufficient power for secondary endpoints or exploratory analyses. Subgroup analyses and moderator analyses involving an interaction term are its examples.

*What else does the general approach cover?*
It suggests saying whether covariates are pre-specified in the protocol itself or later in a Statistical Analysis Plan (SAP). It also suggests stating whether assumptions such as normality will be checked and whether a corrective procedure, for example transformation or nonparametric tests, will be applied.